Suppose an opposing party hides instructions inside a brief, and a legal technology consultant has to explain to a client which part of the system would read those words and what that part is able to do. In the `docket-watcher` managed-agent template from Anthropic's anthropics/claude-for-legal repository, the part is `docket-reader`. It is the only one of the three tiers that touches filings, which the template treats as untrusted input because the filer controls the text. Its tools are `Read` and `Grep` only. Its connectors are trellis and courtlistener, both read-only. What it hands on is JSON that is length-capped and schema-validated. The consultant can show the client that `Write` and `Edit` are absent from this tier's tool list and belong to `tracker-writer`, which never sees raw filings.